A sales rep named Tom brings his own iPhone to work. His employer has Claude's Enterprise plan and requires Microsoft Intune protection on mobile devices. Searching the App Store, he finds two Claude listings and assumes either will do.

They are separate apps. His organization's Intune app-protection policies apply to Claude for Intune, the managed version of Claude for iOS, which the App Store lists as "Claude Intune." Wherever an organization requires Intune protection, employees should install Claude for Intune and not the standard Claude app, whether their iPhone or iPad is managed or employee-owned. Tom installs Claude Intune, which needs iOS or iPadOS 18.0 or later, and signs in with "Continue with Microsoft." His IT team can prevent the mix-up by naming Claude for Intune explicitly when telling staff which app to get.